**Lesson: missing, thinned, and partial data in Claude Enterprise analytics**

A metric can understate reality because a source is absent, because details are withheld, or because coverage is partial. The Claude Enterprise Analytics API has one known limitation of each kind.

**Absent.** Claude Code activity that runs through Amazon Bedrock is not returned by this API at all.

**Withheld.** When an organization uses customer-managed encryption keys (CMEK), Anthropic protects its data by leaving some details of Claude Code and Cowork use out of usage analytics. Two groups of numbers are affected:

- In user activity, under `claude_code_metrics.core_metrics`, `lines_of_code` (lines added and removed) and `commit_count` can be zero, and `pull_request_count` can fall short of the true figure.
- A skill that a user launches in Claude Code or Cowork by typing a slash command, such as `/skill-name`, goes uncounted in skill usage and in the Cowork skill counts in user activity. A skill that Claude invokes without a slash command still registers.

Neither group should serve as a measure of Claude Code or Cowork use under CMEK.

**Partial.** Some Cowork sessions run in the cloud, in Anthropic-managed environments, and several connector counts miss use in those sessions.

The second and third limitations overlap. With CMEK, or under some other data-handling restrictions, `distinct_connectors_used_count`, `distinct_user_count`, and `unclassified_call_count` can be low on any date. The Anthropic account team can confirm whether such a restriction applies to an organization.

*Check your understanding:* a developer at a CMEK organization shows zero commits for a week. Did they stop using Claude Code? The field cannot answer that, since zero is a possible value for an active user.